**Q: My understanding is that the initiating-coverage chart step only checks appearance, and the numbers are assumed right because they came from the model. Correct?**

No. Task 4 (Chart Generation) of the initiating-coverage skill in anthropics/financial-services has a separate data-accuracy checklist alongside its visual one. The plotted data must match the financial model and the valuation it was drawn from. Units and labels have to be proper, such as $ millions or percentages. The scale and range must be appropriate for the data, and time periods must stay consistent from one chart to the next. Calculations behind each chart have to be verified. A revenue chart that looks clean but covers different years from the margin charts, or omits its units, fails this checklist.